Homeowners in a condominium association ask a Claude-based assistant what the bylaws say about balcony repairs. The bylaws sit in the management company's own storage, and Claude reaches them by calling a function that the company's application executes. Residents tend to dispute answers unless they can see the passage behind them, so the developer wants the fetched bylaws to be something Claude can cite.

Claude Platform added support for this on September 3, 2025, when citable documents became supported in client-side tool results. A client-side tool is one that the developer's application runs, and the tool result is what the application hands back after Claude calls it. As of that launch, a document returned in such a result could be citable. The developer can return the bylaws as a citable document in the tool result; the Handle tool calls guide explains the details.